Calling the Claude API, checking `stop_reason`, running tools, appending results and repeating is work that a developer does not have to code manually. The SDK can run that cycle itself, and it also manages the conversation, formats tool results and wraps errors. The developer defines tools as functions, passes in the list, and retrieves the final message. This feature is the tool runner, found in the SDK's beta namespace: `client.beta.messages.tool_runner()` in Python and `client.beta.messages.toolRunner()` in TypeScript.